Whether the second model starts fresh or picks up mid-answer depends on how you call the Claude API. With streaming, everything already delivered stands, and the model taking over builds on the earlier `text` blocks without reading any other block type. Without streaming, the refusing model's unfinished work is missing from `content` and unseen by its successor, but you pay for it and `usage.iterations` records it. Enabling Resumable Messages changes which blocks remain. Both behaviors describe a refusal partway through under the server-side fallback beta.